An industry analyst building a comparison table of AI coding tools has two empty cells in the Claude Code row: which parts a health-data agreement covers, and what encryption choices exist on each cloud. Anthropic's "The enterprise guide to securing coding agents" (November 23, 2026) fills both. On Enterprise plans, BAA (business associate agreement) coverage extends to the Claude Code CLI and to the desktop app's Code tab in local mode, once the HIPAA configuration is applied. The plan, the local mode and the configuration step are all conditions that belong in the cell. For encryption on cloud platforms, the guide lists three options: customer-managed keys in AWS KMS on Amazon Bedrock, CMEK on Google Cloud, or Microsoft Foundry's Hosted on Azure option.